**`compact-2026-09-04`: the single required beta**

`compact-2026-09-04` enables background compaction, the Messages API beta that builds a summary while the conversation continues, and no other beta header is required for it. With the Python SDK it is passed in `betas`:

```python
summary = client.beta.messages.create(
    model="claude-opus-5-6",
    max_tokens=16000,
    betas=["compact-2026-09-04"],
    messages=history.copy(),
    compaction={"type": "summarize"},
)
```

Amazon Bedrock (bedrock-runtime) handles it differently. Background compaction is reached there through the InvokeModel API, and the beta is sent in the request body.